# Troubleshooting: the "Create" item for a remote machine in Claude Desktop

An `sshHostCommands` entry adds an item to Claude Desktop's environment selector, under **SSH** or **Other machines**. The item is named after the entry, so an entry called `Dev box` shows as **Create Dev box**. Selecting it runs the entry's `command` on the user's computer, then connects over SSH to the machine that the command created.

**The item is missing.** Check four things on the test computer:

1. Where the key was set. For a team deployment it belongs in Claude Code's MDM policy or managed settings file on that computer.
2. Whether local sessions are on. The item doesn't appear while they are off.
3. Whether `sshHostAllowlist`, the key that limits SSH sessions to approved hosts, is empty.
4. Whether the computer meets the version and account requirements for `sshHostCommands`.

**The item is gray.** Hover over it, and Desktop shows the reason.

**Hooks were disabled.** The `disableAllHooks` key affects more than hooks. If hooks are disabled with it, `sshHostCommands` entries are turned off too, including those that an administrator deployed.

**The program's path contains a space.** Wrap the path in single quotes. Support for single and double quotes starts with Claude Desktop v4.16336.0, and quotes work only around the program's path, so they can't be used for arguments.

**The tool works in a terminal but needs a login.** Desktop gives the program neither a terminal nor input. Have users sign in from a terminal before they select the item.

**Provisioning is slow.** Desktop stops the program after 10 minutes. A machine that the command already made remains even if Desktop didn't save its host, so delete it with your tool if it isn't needed.